# Connector Categories in the Common Room Plugin

The Common Room plugin is a partner-built plugin in the anthropics/knowledge-work-plugins GitHub repository. It connects Claude to Common Room and equips it with ten skills covering common sales rep workflows, among them account research, call prep and weekly briefings. The tools it works with fall into two groups: one required data source and two optional connector categories.

## The required data source

Every skill and command in the plugin takes Common Room as its primary source of data, reached through the Common Room MCP (Model Context Protocol) server at `mcp.commonroom.io/mcp`. That server is listed in the plugin's `.mcp.json` file. The plugin functions only when the server is both connected and authenticated.

## Placeholders for other tools

For tools other than Common Room, the plugin's files refer to a category instead of a particular product. They use the form `~~category`, a placeholder standing for whatever tool the user has connected in that category. Two placeholders appear in this plugin: `~~calendar` and `~~conversation intelligence`.

Each category has an included server and another option:

- **Calendar**, written `~~calendar`. The included server is Google Calendar, via MCP. Outlook / Microsoft 365 Calendar is the other option.
- **Conversation intelligence**, written `~~conversation intelligence`. The included server is Zoom, via MCP. Gong is the other option.

When a plugin file mentions `~~calendar`, the reference therefore means Google Calendar for a user who connected Google Calendar, and Outlook / Microsoft 365 Calendar for a user who connected that instead. The same holds for Zoom and Gong under `~~conversation intelligence`.